`MCPError` is the exception that `call_tool` in the Python MCP SDK (2.4.0 or higher) raises when a call to a Model Context Protocol server doesn't go through. The client in the 2026-07-28 MCP client tutorial catches it without ending the query. It builds a `tool_result` for that call whose content names the tool and the error, sets `is_error` to `True`, and uses `continue` to move to the next tool call of the turn.

```python
except MCPError as error:
    final_text.append(f"[{tool_use.name} failed: {error}]")
    tool_results.append(
        {
            "type": "tool_result",
            "tool_use_id": tool_use.id,
            "content": f"Tool call {tool_use.name} failed: {error}",
            "is_error": True,
        }
    )
    continue
```